**I added up the cost of every thread in my multiagent session and it doesn't match the session's cost. Bug? Which number goes in my report?**

That mismatch is expected, and the session-level `usage.list_cost` is the authoritative figure. In a Claude Managed Agents multiagent session (beta), threads are the separate event streams in which the agents run, and a thread can report its own `usage.list_cost`. Those per-thread figures do not sum to the session total for two reasons. The session figure also includes session running time, and each figure is rounded independently. Report the session's `usage.list_cost` as the total, and don't try to rebuild it by adding up the threads.